**Q: What makes porting a huge codebase a good job for AI agents specifically?**

Anthropic's July 16, 2026 guide to code migrations with Claude Code lists several properties. The work is parallel: it spans thousands of independent units such as files and crates, so agents can work simultaneously. The context is clear, because the old code serves as a spec. Many large codebases also include a test suite, which the guide calls a built-in referee; Anthropic says agents perform best when verification is objective, since they can work against a ground truth for days without a human arbitrating quality. And the queue writes itself: each failed compiler or test run becomes the next item for an agent to fix.